A consultant working from a hotel room finds that Claude Code keeps holding back actions it would normally approve for her. She can't tell whether the hotel network or the service is responsible.

The message from auto mode, where a classifier model decides whether actions get approved automatically, can tell her. When Claude Code can determine the failure category, it names it in parentheses after `temporarily unavailable`:

```text
<model> is temporarily unavailable (rate-limited), so auto mode cannot determine the safety of <tool> right now
```

The five categories are `(rate-limited)`, `(overloaded)`, `(server error)`, `(timed out)` and `(connection failed)`. If `(timed out)` or `(connection failed)` repeats, she should check her connection. In an interactive session she presses `Ctrl+O` to read the message in the transcript viewer. Before v2.1.229, the message never named a category and read `Wait briefly and then try this action again`.